# How to move a Claude Console plugin submission to the developer portal

Anthropic's directory lists plugins and connectors inside Claude. Plugin submissions once went through a form in the Claude Console, which is no longer supported. The developer portal at claude.ai/directory/manage now handles a listing from start to finish: submitting, following each submission's status, publishing new versions, viewing usage, and changing or delisting.

## What moving adds

A listing submitted before the portal existed stays as it is. Moving it brings three additions:

* New versions, which the directory scans and, after they are published, serves to the people who have your plugin
* A status for each submission
* Usage figures for a published plugin

## Before you begin

Submitting requires a claude.ai account on Pro, Max, Ultra, Team or Enterprise. On Team and Enterprise an Owner can submit, and on Enterprise an Owner can also grant the **Directory** permission to other members through a custom role.

## Steps

1. In the Claude Console, open **Plugin submissions**.
2. Look for a **Withdraw** button on your submission.
3. If the button is there, select it. Then open claude.ai/directory/manage from a claude.ai account and submit the plugin again: select **Submit new** and choose **Plugin bundle**.
4. If the button is missing, the move happens by email. First delete any draft you saved in the portal for that repository and folder. Then write to `directory@anthropic.com` and ask for the submission to be moved. The email replaces starting a new portal submission.